**Q: My Claude request timed out upstream and came back as an error, yet none of my backup models ran. Is the SDK's refusal fallback broken?**

A: It's working as designed. The client-side refusal fallback middleware, a beta feature of the Claude SDKs that retries a refused request on another model, looks for one signal only: a response with `stop_reason: "refusal"`. The refusal's category makes no difference, since all categories trigger a retry. An error on the first request isn't a refusal, so the middleware doesn't start on your fallback list, and your code receives the error just as it would with no middleware installed. Keep your ordinary error handling around the call for those failures.